**Doesn't Gamma just apply a layout? I assumed I'd still write all the slide text and pick the pictures myself.**

That assumption undersells what Gamma claims to do. On its Claude Marketplace listing, Gamma is said to handle four parts of a presentation: structure, layout, imagery and copy. The text and pictures are included along with the arrangement of the slides. What you supply is either a description of your topic or your source material, which you connect to Gamma. The listing presents this as a way to "dramatically reduce presentation prep," though it gives no figure for the time saved.